**Q: I'm scripting our self-hosted Claude Managed Agents install. Can the script regenerate the agent identity signing key on every run?**

It shouldn't. Repeating the key creation and the public key export can overwrite your key and publish a different one, and receivers then refuse the tokens that your servers sign. Receivers are the MCP servers or gateways that check agent identity tokens against your published public keys.

Create the key once, from the top of the extracted archive:

```bash
mkdir -m 700 agent-identity
openssl genpkey -algorithm RSA -pkeyopt rsa_keygen_bits:2048 -out agent-identity/signing-key.pem
```

The result is a 2048-bit RSA private key at `agent-identity/signing-key.pem`, inside a directory with mode 700. Keep these commands, and the `export-issuer` step that publishes the public keys, out of anything that reruns automatically.